Customer success staff at a running coach app ask for a tab on each runner's account page that lists any Anthropic review of that runner's Claude chats. The developer's first idea is a scan of every stored message ID.

A direct link may already exist. Access Transparency events on Claude Platform's Compliance API Activity Feed can include `user_profile_id`, a string in tagged ID format (`uprof_...`). It names the user profile under which the content was created. It applies to accessed content, reported as `anthropic_access`, and to preserved content, reported as `cmek_preserve` when Anthropic keeps content beyond the standard retention window.

The field appears only if the content was created under a user profile; otherwise the key is absent. So the tab matches on `user_profile_id` where it exists, and events without it go to a general list.